# Worked example: tuning Claude Code on Amazon Bedrock and pinning a Fable model

A developer already runs Claude Code against Amazon Bedrock. She wants the `eu` inference profile prefix tried first, the priority service tier, and a fixed model behind the `fable` alias. She adds this block to `~/.claude/settings.json`, replacing the placeholder with her model ID:

```json
{
  "env": {
    "ANTHROPIC_BEDROCK_REGION_PREFIX": "eu",
    "ANTHROPIC_BEDROCK_SERVICE_TIER": "priority",
    "ANTHROPIC_DEFAULT_FABLE_MODEL": "<fable-model-id>",
    "ANTHROPIC_DEFAULT_FABLE_MODEL_NAME": "Team Fable",
    "ANTHROPIC_DEFAULT_FABLE_MODEL_DESCRIPTION": "Pinned for this team"
  }
}
```

**The prefix.** Claude Code normally derives a cross-region inference profile prefix from the AWS region. With `ANTHROPIC_BEDROCK_REGION_PREFIX` set, it tries her choice first. The allowed values are `us`, `eu`, `apac`, `jp`, `au`, and `global`. She needs Claude Code v2.1.224 or later, and the variable would be ignored in an AWS GovCloud region.

**The tier.** `priority` is one of three Amazon Bedrock service tiers that `ANTHROPIC_BEDROCK_SERVICE_TIER` can select. The other two are `default` and `flex`.

**The pin.** `ANTHROPIC_DEFAULT_FABLE_MODEL` does two jobs. The `fable` alias now resolves to her ID, and Claude Code recognizes that ID as a Fable model for automatic model fallback on third-party providers.

**The labels.** In the `/model` picker, the pinned row reads "Team Fable" with her description. Had she left out the name variable, the row would show the model's name if Claude Code recognized the pinned ID, and the pinned ID otherwise. Without the description variable, a default description beginning `Custom Fable model` would appear.